At a marketing agency on Claude's Enterprise plan, account manager Lucía hears that a colleague built a personal skill for writing campaign briefs. Several teammates already use it. The agency's Owner, Dev, wants to know who made it, who has a copy, and whether anyone has asked to offer it company-wide.

Dev can read all three answers in Claude's **Organization settings**. The **Inventory** tab of **Plugins & skills**, or the **Plugins** page, includes items members created, and their **Source** column reads **Member**. Selecting the row opens the item's page. For a plugin or skill that a member created for themselves, that page shows who created it, who they've shared it with, and any request to publish it. Team organizations have the same view. If a publish request exists, Dev approves or denies it under **Requests**.